`BetaPluginMarketplaceValidationReport` is the object returned by Validate Plugin Marketplace Archive, the Plugins API endpoint that lets Claude Enterprise organizations check a zipped plugin marketplace. It holds the outcome of the validation as a report and is not a stored object, so nothing in it can be retrieved afterwards. The call that produces it also records nothing on the Compliance API activity feed.